**A software question that gets medical content**

"How many bugs did engineers fix this year?" is clearly a software engineering question, yet a Retrieval Augmented Generation (RAG) system might respond with information about medical research. This can happen when one document covers both subjects and the medical part happens to use "bug" in another sense. The underlying problem is poor text chunking, the step where documents are divided into pieces for retrieval, and it applies to RAG pipelines built with Claude on Google Cloud's Vertex AI.